Twenty years of running a commercial bakery taught the founder how production schedules go wrong. Now she codes her own planning tool, and she has been revising Claude's scheduling instructions by guessing what might confuse it.

Iterative development of an Agent Skill on Claude Platform replaces the guessing with observation, and it draws on three contributors. She provides the domain expertise: proofing times, oven capacity, delivery order. Claude A, the instance that helps write and refine the Skill's `SKILL.md`, identifies what an agent needs. Claude B, an instance with the Skill loaded, reveals gaps through real usage when it builds actual schedules. Each time Claude B misses something, she describes it to Claude A, applies the refinement and tests again with Claude B. The Skill improves on the basis of observed behavior rather than assumptions.